**So I typed `ant beta:agents list --transform id -r --max-items 5` in my terminal and got some interactive browser thing. My flags did nothing. Is this a bug?**

It's expected behavior. At a terminal with no `--format`, the list and retrieve commands of the Anthropic CLI (`ant`) open `explore`, an interactive text interface. Before `ant` 2.17.0, `stream` commands do so too. On lists and streams, `explore` ignores `--transform`, `-r` and `--max-items`, which are exactly the three flags you passed.

For a list, name the format explicitly with `--format json`:

```sh
ant beta:agents list --transform id -r --max-items 5 --format json
```

That keeps the command out of `explore`, so your field extraction, unquoting and result cap are no longer ignored.